The Usage and Cost Analytics API and the Rate Limits API each hold half of a headroom review on Claude Platform. Headroom here means the gap between what an organization has used and what its rate limits allow. Past usage comes from the Usage and Cost Analytics API. The configured limits come from the Rate Limits API, which is part of the Admin API and covers the organization and its workspaces. Comparing the first set of numbers against the second shows how much room remains under each limit.